**Who can effectively publish your organization's MCP servers?**

The question to ask about a CI credential for the MCP Registry (preview) is who can make code run in a job that sees it. With a plain GitHub repository secret, the default answer is anyone with write access, through branch or tag pushes, rather than organization Owners alone. The stakes extend past one repository: logging in to an organization namespace produces a registry token able to publish or overwrite every server under `io.github.<org>/*`.